Every morning before his nursing shift, Tomás copies crypto prices from an exchange page, pastes them into a chat and tidies the columns so that Claude can discuss them. A friend offered to write him a script, but Tomás does not want code to maintain.

The Gemini MCP plugin is presented as a way to drop those steps for data from the Gemini digital-asset exchange. According to its listing in the Claude plugin marketplace on claude.com, a user can ask a natural-language question and get grounded answers drawn straight from Gemini's APIs, "with no copy-pasting, custom scripts, or manual data wrangling." An API is the interface through which software requests data from a service. The plugin connects Claude to that data directly, so Tomás would add it to Claude and type his question in ordinary words instead of assembling the numbers himself.